**The `served_version_id` argument of `plugins.update` (Python)**

`served_version_id` is the keyword argument of `client.organization.plugins.update` in the Python SDK. It names the plugin version that members of a Claude Enterprise organization should be served, and the plugin's ID goes first as a positional argument. The Plugins API replies with the plugin, whose `served_version_id` now holds the value you sent and whose `served_version_pinned` is `true`.

```python
client = anthropic.Anthropic()

plugin = client.organization.plugins.update(
    "plugin_01Hq3vX8kZcN2mB7pR4tY9wL",
    served_version_id="pluginver_01Jd5sK2nQ8wE4rT6yU1iO3p",
)

print(f"served_version_id: {plugin.served_version_id}")
```